A game studio generates enormous dialogue files for background characters and stitches them together from several calls, because a single reply stops too early.

On the synchronous Messages API, Claude Fable 5.2, Claude Opus 5.6, Claude Sonnet 5.6 and Claude Haiku 5.5 all cap output at 128K tokens. A higher ceiling of 300k output tokens exists in beta, only on the Message Batches API, with this beta header:

```
output-300k-2026-03-24
```

The models that support it are Claude Opus 5.5, Claude Opus 5, Claude Opus 4.8, Claude Opus 4.7, Claude Opus 4.6, Claude Sonnet 5.5, Claude Sonnet 5, Claude Sonnet 4.6 and Claude Haiku 5.5. Among the four latest models, only Claude Haiku 5.5 is on that list. The studio can drop some stitching by picking a listed model and submitting the work as a batch with the header.